# Three agents, one symptom: case studies in Claude API cache rewrites

Each hypothetical agent below uses prompt caching, which reuses a stored prompt prefix up to a `cache_control` breakpoint. Each reports `cache_creation_input_tokens`, the tokens written to cache, close to the full conversation length on every request. That pattern is unhealthy, and it has three possible origins.

**Case 1: the research agent.** It runs with thinking enabled on a model that strips prior-turn thinking blocks. The invalidation takes place on the server, after the payload leaves the client. A diff of request bodies cannot locate it, and neither can cache diagnostics, the opt-in server-side comparison available on some platforms. The clue is the combination of model and thinking setting.

**Case 2: the build agent.** Within one turn it appends more than 20 positions. The cache looks back across a 20-block window for the previous entry, and such a turn pushes that entry out of reach. The conversation gets rewritten although the overlapping payload bytes are identical, so diffs and diagnostics again report nothing. Count positions carefully: a run of parallel tool calls collapses into one position, so many simultaneous calls do not by themselves exceed the limit.

**Case 3: the support agent.** Its history-editing code alters an old message ahead of the breakpoint. The prefix really differs between requests, and a payload diff or cache diagnostics identifies the point of divergence.

**Order of work.** Cases 1 and 2 are invisible to both comparison tools, so eliminate them first by inspecting the model and the shape of the turns. Start diffing payloads only once both are excluded.